**PR Steward pushed a "fix" to my branch that I don't want. Can I just revert it and move on?**

Stop it before you revert. PR Steward, the agent that pushes fixes to GitHub pull requests, can make the same fix again after a revert, so the order matters:

1. Hold PR Steward back. Remove the `claude-pr-steward-watching` label, or post `@claude stop` as the whole comment.
2. Revert the commits by `Claude <noreply@anthropic.com>` that you want to undo.

To find the commits, read the progress comment that PR Steward posted after that push. If you muted its comments, look for the fix in the pull request's commit list. PR Steward stays stopped when you push later, so pushing the revert doesn't restart it.